"Claude Code: Foundations" is an on-demand webinar presented by Anthropic's Claude Code specialist team. It runs for one hour and is aimed at people who are new to Claude Code, Anthropic's agentic coding tool. The session is a hands-on introduction, and its live demos, which appear throughout the hour, are run against a real service.